**Coordination tools for a lead-and-helpers team**

The Claude Cookbook recipe "Multi-agent teams under latency pressure and budgets" (published September 18, 2026) builds an agent team in Python on the Messages API. A lead agent spawns helper agents, and the team coordinates through three client-side tools, meaning tools that the developer's own code executes. All three are defined with one small function, which also builds the developer's task tools:

```python
def tool(name: str, description: str, properties: dict, required: list[str]) -> dict:
    schema = {"type": "object", "properties": properties, "required": required}
    return {"name": name, "description": description, "input_schema": schema}
```

`send_message` lets an agent write to one or more teammates. Both of its parameters are required: `recipient_ids`, an array of strings with `minItems` 1, and `content`, a string. The text is appended to each recipient's next tool result.

`wait_for_message` has no parameters, so it is defined with an empty properties dict and an empty required list. It blocks until another agent messages the caller or a helper finishes. Waiting is not the only way to receive mail, because messages also arrive appended to the result of any other tool call.

`create_subagents` is the lead's tool for spawning helpers that work in parallel with it. The call returns immediately with the new helpers' ids. It requires `base_instruction`, a string, and `per_helper_instructions`, an array of strings with `minItems` 1 and `maxItems` set to `MAX_HELPERS`, which the recipe sets to 4 as a cost guard. Every helper receives the base instruction plus its own entry from the array, has the same task tools as the agent that spawned it, and reports its findings back when it finishes.